**We run a self-hosted Agent Proxy with Claude Tag. Some entries in the network events export have no response status. Is something broken?**

A missing response status is expected for requests that your self-hosted Agent Proxy forwards itself. For such a request, the entry in the export records Anthropic's answer to the proxy. It doesn't record that the proxy sent the request, so the entry has no response status.

Don't read these entries as proof that the request was sent onward. The export, found on the **Network events** tab of the Claude Tag Activity page, is also best effort in general and can miss requests. To find out whether Claude made a request to a connected service, check that service's audit log alongside the export.